**Q: We copied a Claude Code self-hosted deployment recipe unchanged, so every session is isolated in its own container, correct?**

Not as written. The recipes use `--capacity 4`, where `--capacity` caps how many sessions a runner handles at once. One container therefore serves up to four concurrent sessions from the same locked owner, which isn't per-session container isolation.

Before connecting the environment to production systems, pick one of two options. Run at `--capacity 1` with one container per session, or use on-demand runners, which also keep the environment secret off the hosts that run sessions. Adding the Anthropic git proxy to a recipe also means changing `--capacity` to `1`. Self-hosted environments are in public beta on Team and Enterprise plans.